**Transport error versus blocked error**

*`DlpWebhookTransportError` and `DlpWebhookBlockedError` both sound like "couldn't reach you." What's the difference?*

It comes down to whether the connection went wrong or the URL was unusable from the start. In Inference hooks for Claude Enterprise, `DlpWebhookTransportError` means the connection to your AI security server failed or dropped before a complete answer arrived. Causes include a hostname that didn't resolve, a refused or reset connection, and a failed TLS handshake, and a network problem on Anthropic's side can appear this way too.

`DlpWebhookBlockedError` means nothing was sent at all, because the endpoint URL isn't `https://` on port 443 or can't be parsed. Fix the URL for that one.

Both are listed under the `webhook_error` category, and neither counts toward the circuit breaker that stops enforcement.